**The Vault admin handed me a role ID and a secret ID. Where does each one go for the agent server?**

They go to different places. On a self-hosted Claude Managed Agents server that logs in to HashiCorp Vault with AppRole, the role ID is written in the settings file, while the secret ID stays in a file whose path you give in `secret_id_file`:

```yaml
secret_store:
  type: hashicorp_vault
  address: https://vault.internal:8200
  prefix: cma-server/prod/
  approle:
    role_id: <role-id>
    secret_id_file: /run/vault/secret-id
```

The server also needs permission on its prefix. Replace the placeholders in the archive's `iam/hashicorp-vault-policy.hcl`, and attach that policy to the identity that the server runs as. AppRole works with Docker Compose, on a host, and with the server Helm chart. Set it as the only login method in the block.